An edit to a product listing rests on the listing's attributes, its description and its review snippets, and a row of search results does not hold those. They live in the full record. For that reason the merchant agent's catalog-listings skill, in Anthropic's anthropics/commerce-agents repository on GitHub, makes fetching the record a step that comes before any proposed edit, and it directs Claude to do the fetch with `get_listing`.